An HTTP forward proxy is a supported way for the Claude Enterprise MCP tunnel stack to reach Anthropic. The stack is the group of containers that runs in your network and links private Model Context Protocol (MCP) servers to claude.ai, and it depends on outbound connections. A forward proxy is a different thing from `mcp-proxy`, the stack's own component that matches the hostname of each request to a route pointing at an internal MCP server.